A PHP developer building a property-listing writer set up automatic model switching for declined requests. Some calls never switch, and the planned Microsoft Foundry deployment doesn't seem to offer a place to make it work.

Both symptoms follow from the scope of the beta refusal fallback middleware, `RefusalFallbackMiddleware` in PHP. In every Claude SDK that has it, the middleware acts only on Create a Message calls made through the beta namespace, streaming or not. All other calls pass through untouched, so a message call outside the beta namespace gets no retry. Moving those calls to the beta namespace brings them under the middleware.

Foundry needs a different fix. The PHP clients for Microsoft Foundry and for Amazon Bedrock (`bedrock-mantle`) have no beta namespace. There the developer writes the retry by hand, checking for `stop_reason: "refusal"` and resending to another model.